A Claude Code session running on Opus 5, Opus 5.5, Sonnet 5.5 or a Fable model can end up on a different model when a category is flagged and that category has a fallback model. The move applies to the session, and it is visible in two places: a transcript notice and the model reported by `/model`. This mechanism is called automatic model fallback.